**I left out `async_tools`, yet the response contains it**

*Newbie question. I created a Managed Agents session without mentioning async tools, and the response has `{"type": "disabled"}` for it. Did I do something wrong?*

Nothing is wrong; that's the expected response. Claude Managed Agents (beta, header `managed-agents-2026-04-01`) gives you two valid ways to create a session without async tools. You can omit `async_tools`, as you did, or you can send it explicitly:

```json
"async_tools": {"type": "disabled"}
```

Both ways, the response has `{"type": "disabled"}`. The form to avoid is `"async_tools": null`. It may look equivalent to leaving the field out, but the API doesn't accept it and returns a 400.